**What does "Active (legacy)" mean in practice for Claude Opus 4.6? Those two words seem to contradict each other.**

They describe two separate things. "Active" means that Claude Opus 4.6 is still available. "Legacy" means that it is no longer the current Opus model; Claude Opus 5.6 holds that role now. Claude Opus 4.6 was released on February 5, 2026, and its retirement is set at not sooner than February 5, 2027. Read that second date as a lower bound and not as a scheduled shutdown day. Existing integrations on `claude-opus-4-6` can keep calling the model, and Anthropic's guidance is that developers should consider migrating to Claude Opus 5.6. A migration guide covers what changes between the two models.